**Q: Some of our teams run Claude Code on Bedrock and others on Foundry. Do I need a different mod lockdown for each cloud?**

One policy covers them, provided you deliver it as a file or through MDM. The managed setting `allowManagedModsOnly`, which makes Claude Code's built-in guard refuse user-installed mods (plugins that run code inside Claude Code), works the same way on Amazon Bedrock, Google Cloud's Agent Platform, and Microsoft Foundry with either of those two delivery methods. That statement applies to file and MDM delivery specifically. If you plan to deliver managed settings from the claude.ai admin console instead, check platform availability for that method before relying on it for these providers.